During a quarterly cleanup, an IT administrator wants to see which of her organization's registered storage buckets aren't attached to any user profile. Her plan so far is to fetch everything and scan the results by eye for entries that lack an owner.

A shorter route exists in List External Storage, the beta Claude API endpoint `GET /v1/organizations/external_storage`. Its `user_profile_ids[]` query parameter normally narrows results to storage bound to the listed `uprof_...` IDs, but an empty entry matches External Storage that is bound to no user profile.

```bash
curl -G https://api.anthropic.com/v1/organizations/external_storage \
    --data-urlencode 'user_profile_ids[]=' \
    -H 'anthropic-version: 2026-10-21' \
    -H 'anthropic-beta: efs-2026-10-01' \
    -H "Authorization: Bearer $ANTHROPIC_API_KEY"
```

If she adds real profile IDs to the same request, the parameter still takes at most 10 entries, counting repeats.